Priyanka leads a small backend team whose developers run Claude Code every day. Her services already report what they are doing through OpenTelemetry, and she wonders whether the coding assistant sessions can be watched in the same way instead of remaining a blind spot.

The Dash0 plugin answers her question. It is made by Dash0, appears in the plugin marketplace on claude.com, and provides OpenTelemetry observability for Claude Code sessions. Observability here means that what happens during a session gets recorded as telemetry that she can inspect afterward. Because the plugin uses OpenTelemetry, often shortened to OTel, the session data takes the same form her team already works with. To get started, she opens its listing at claude.com/marketplace/plugins/dash0, which offers an install option and a link to view the plugin's source.